Two screens in a board-game rules app need different things from the same agent. The casual help screen should pick up whatever the team last published, while the tournament screen must keep using the first edition of the agent.

Claude Managed Agents (beta) handles both, because agents are versioned resources and the form of the `agent` argument decides which version a new session runs. A session is an instance of the agent within an environment. In the Python SDK, a plain ID string selects the latest version, and an object with `type`, `id` and `version` pins the session:

```python
# Casual screen: latest version
session = client.beta.sessions.create(
    agent=agent.id,
    environment_id=environment.id,
)

# Tournament screen: version 1
pinned_session = client.beta.sessions.create(
    agent={"type": "agent", "id": agent.id, "version": 1},
    environment_id=environment.id,
)
```

One agent serves both screens, and only that argument differs.